The `/new-sdk-app` command of the agent-sdk-dev plugin gives users examples when it asks what kind of Claude Agent SDK agent they are building: a coding agent (SRE, security review, code review), a business agent (customer support, content creation) or a custom agent whose use case the user describes. It then asks where to begin, with three options: a minimal "Hello World" example, a basic agent with common features, or a specific example based on the user's use case.